**Q: Firewall team wants a host list for Entra ID sign-in with Claude Desktop on 3P on Foundry. Just the Foundry endpoint?**

You need two hosts. Sign-in reaches `login.microsoftonline.com` as well as your Microsoft Foundry endpoint, which the app builds as `<resource-name>.services.ai.azure.com`. You don't have to assemble the list by hand: once `inferenceFoundryResource` and `inferenceFoundryTenantId` are set, both hosts show up automatically in the **Egress** section of the in-app configuration window (**Developer > Configure Third-Party Inference…**). If you route requests through a gateway that you operate, that section lists the gateway's host in place of the resource host, so check it after setting the gateway up.